**My images are uploaded through the Files API and some PDFs are passed as links. Will that code run unchanged against Claude on Google's managed offering?**

It won't. Claude Models on Google Cloud (Google managed), the offering that Google operates as part of Google Cloud's Agent Platform, lacks two input sources. One is the Files API. The other is URL sources, and that gap covers images as well as documents. Any request that points Claude at an uploaded file or at a web address for an image or document depends on something this offering doesn't provide, so find those code paths and rework them before you switch. The Messages API itself is supported there.